Over several months, Hiro's instructions for Claude Code have swollen. He is a technical writer, and what started as a short style note now contains a terminology table, formatting rules for four document types, and a step-by-step link-checking procedure spelled out in prose. All of it sits in one SKILL.md file, the file in which a Claude Code skill is written, and it has become hard to maintain.

Larger Claude Code skills can be organized using three techniques: progressive disclosure, reference files, and executable scripts. For Hiro, the terminology table and the per-document rules are candidates for reference files, and the link-checking procedure is a candidate for an executable script. The Claude Academy course "Introduction to agent skills" teaches how to organize larger skills with all three, as part of a workflow that keeps Claude context-efficient.